A class's grade and its reading level can differ, and a teacher may give them separately. When a teacher says "my 6th graders read at a 2nd–4th grade level", the content stays at grade 6 while the wording drops to short sentences, everyday words and a single instruction at a time. Matching student pages to the reading level in this way is required by `references/output.md`, the output contract of `k12-lesson-plan-creation`, an agent skill for Claude for Teachers published in anthropics/k12-teacher-skills on GitHub.